**With the Messages API I pass `inference_geo` on every call. Where does it go for Claude Managed Agents, and can one session differ from the rest?**

Managed Agents moves the setting up to the agent. You pin `inference_geo`, the value that decides which geography serves model requests, in the agent's model configuration. Sessions running that agent then use the pinned geography, either `"us"` or `"global"`.

A single session can differ: override the pin when you create that session. This is available on the Claude API and Claude Platform on AWS, for models that support data residency. Keep cost in mind, because when an agent pins `"us"`, model requests in its sessions are priced at 1.1x the standard rate.